**Keeping MCP argument suggestions from disclosing information**

Autocompletion suggestions can reveal information, so a Model Context Protocol (MCP) implementation MUST prevent information disclosure through them and MUST control who gets access to sensitive suggestions. Two further obligations concern the requests themselves: all inputs have to be validated, and appropriate rate limiting has to be in place. Together these four MUST-level rules make up the security requirements of MCP completion, the feature behind `completion/complete`.